A busy privacy counsel reaches the end of a long contract review memo and wants her options laid out, without the tool choosing among them for her.

The dpa-review skill, part of the privacy-legal plugin in Anthropic's claude-for-legal repository, closes its review of a Data Processing Agreement with a next-steps decision tree, a set of branches for what to do next. The tree follows the `## Outputs` section of CLAUDE.md. There are five default branches: draft the X, escalate, get more facts, watch and wait, and something else.

Claude is told to customize these options to what the review just produced, because the defaults are "a starting point, not a lock-in." The skill states the division of roles as "The tree is the output; the lawyer picks."